When thousands of developers start signing in through a Claude apps gateway, the per-IP sign-in limits can be hit for one of two reasons. The gateway may be counting everyone as the load balancer's address, or many developers may leave the network through a few NAT or VPN egress addresses and share those limits. The fixes have an order. First, a load balancer that appends client addresses to `X-Forwarded-For` goes into `listen.trusted_proxies`. If addresses remain shared after that, the next step is increasing `rate_limits`.